# What Happens to Claude's Outgoing Request When a Claude Tag Credential Applies

A Bundle credential in Claude Tag pairs a secret with rules about where the secret goes. Credentials are managed through the Claude Tag API, a beta for Claude Enterprise organizations only. Following one request from Claude shows what each rule contributes.

**The destination decides the match.** Two fields describe the requests that receive a credential. `allowed_hosts` is mandatory and names the hosts. `path_prefixes` is optional and narrows the match to certain paths; a credential without it covers all paths. For a `gcp_service_account_key` credential, the hosts are those of the Google APIs that Claude calls, such as `storage.googleapis.com`. The Google host that issues tokens can stay off the list.

**Claude's own `Authorization` header is dropped.** On a match with any of the four types (`bearer`, `basic`, `gcp_service_account_key`, `oauth2_jwt_bearer`), Claude Tag removes whatever `Authorization` header Claude supplied. The removal also happens when the credential authenticates through some other header, so a `bearer` credential that sets only `X-Api-Key` still causes it.

**The credential's authentication is added.** What gets added depends on the type:

- A `bearer` credential adds every entry of its `headers` list. Each entry has a `name` and a secret `value`, both required, and it replaces a header of the same name that Claude sent. The `value` is the entire header value, so an `Authorization` entry reads `Bearer YOUR_TOKEN` with the scheme included, and it can't begin or end with a space.
- A `basic` credential sends its `username` and `password` by HTTP Basic authentication. Both are required secrets, although `password` may be `""`, and some services expect their API key in `username`.
- A `gcp_service_account_key` credential adds an access token that Claude Tag gets from Google.